**Q: Can I find out when the Claude API discards thinking blocks, and choose what happens if I've edited earlier history?**

One beta header, `thinking-binding-controls-2026-08-01`, gives you both.

For visibility, it adds an `input_transformations` field to the response, which reports thinking blocks that were dropped. A drop happens, for example, when a block from Claude Fable 5.1 or Claude Mythos 5.1 is replayed to an earlier model.

For control, it lets you set `prefix_mismatch_behavior`. On Claude Fable 5.1, the API checks that `system`, `tools`, and earlier messages are unchanged ahead of a replayed thinking block. This setting decides whether blocks that fail the check are rejected or dropped.